**I built a little interactive page with Claude in a chat last week, in Claude Desktop on 3P. Can I keep working on it from a Code session?**

You can, on a recent enough version. That page is a live artifact, an interactive page that Claude saves on the device. In Claude Desktop on third-party (3P) 20.10192.0 or later, Claude can make and change live artifacts in Code sessions that run on your computer, including ones that a chat or task made.

Expect a prompt if you're in **Manual** mode. Claude asks before it makes a live artifact in a Code session, and before it first changes one that it hasn't saved in that session. Your page from the chat falls under the second case.